**Recommending a supplier whose approval is unconfirmed**

Buyers can see a bid from a supplier whose approval has not been confirmed, because the `supplier-quote-request` comparison does not hide it. The condition applies at the point of recommendation: if the skill recommends that bid, it has to name the requalification that must come first. In Anthropic's claude-for-manufacturing plugin, the supplier-bid contract attaches this handling to bids recorded as `approval_status: not_confirmed_approved`.